**Q: What changed in Claude Code's OpenTelemetry output in late April 2026? Our queries on `api_request` treat numeric attributes as strings.**

Two releases dated April 28, 2026 changed it.

Version 2.1.122 is the one that affects your queries: it began emitting numeric attributes on `api_request` and `api_error` log events as numbers instead of strings. It also added the `claude_code.at_mention` log event, which covers `@`-mention resolution.

Version 2.1.121 added three attributes to LLM request spans: `stop_reason`, `gen_ai.response.finish_reasons` and `user_system_prompt`. The last one is gated behind `OTEL_LOG_USER_PROMPTS`, so don't expect `user_system_prompt` on spans unless that is enabled.

Update your queries to expect numbers for data from 2.1.122 onward.